**Comparing inboxes, threads, drafts and attachments in the AgentMail connector**

The AgentMail connector for Claude gives AI agents their own email inboxes. Over MCP (the Model Context Protocol) it exposes six capability groups: inboxes, messages, threads, search, drafts and attachments. The groups differ in how many operations they offer, as these comparisons show.

**Drafts have the widest set, with six tools.** An agent can create, list, read, update, send and delete drafts using `create_draft`, `list_drafts`, `get_draft`, `update_draft`, `send_draft` and `delete_draft`. Sending a draft supports scheduling.

**Inboxes have five tools.** They run from creation to removal: `create_inbox`, `list_inboxes`, `get_inbox`, `update_inbox` and `delete_inbox`. The pattern matches that of drafts, apart from the send step.

**Threads have four tools.** A thread is a full conversation, and the connector can list, read, label and delete it. The tools are `list_threads`, `get_thread`, `update_thread` and `delete_thread`. Unlike inboxes and drafts, threads have no create tool among those listed.

**Search has two tools.** Full-text search spans threads and messages, through `search_threads` and `search_messages`.

**Attachments have one tool.** `get_attachment` retrieves an attachment by its ID, and text extraction is available for two file formats, PDF and DOCX.

Side by side, inboxes, threads and drafts each have list, get, update and delete tools, while the attachment group is described only in terms of retrieval.